**Okay, this one surprised me. I only asked the Claude API to count the tokens in a conversation, and it came back with a 400 about a thinking block's signature. Surely counting doesn't validate anything?**

It can reject a request. On the Claude API, token counting can return the same 400 error that a Messages request gets when a thinking block fails the prefix check:

```text
messages.1.content.0: Invalid `signature` in `thinking` block. The block is bound to a different conversation. Remove the block, or set `thinking.block_binding.prefix_mismatch_behavior` to "drop_block".
```

The prefix check is part of preserved thinking, on models such as `claude-opus-5-6`. A block fails when something before it changed after Claude produced it, or when a thinking block between others was left out or moved. Retrying the identical count won't help, because the history still contains the change.